**Staging and production are separate workspaces in the same organization. Same org should be enough to redeem a fallback credit token, right?**

No, both have to match. With fallback credit (beta), the token that comes with a refusal belongs to the organization and the workspace that received that refusal. This holds on the Claude API, and Microsoft Foundry binds tokens the same way.

A production token presented from your staging workspace produces a 400 error or the reason `wrong_workspace`. Crossing organizations produces a 400 error or `wrong_organization`. A third reason, `wrong_platform`, also says the token was issued somewhere else. All three have one remedy: send the retry from where the refusal came, before the token's 5 minutes run out.